Enriching companies and finding contact data through Claude are each served by a matched pair of tools, one named for estimating the job and one for creating it. For companies the pair is `estimate_company_enrichment_job` and `create_company_enrichment_job`; for contacts it is `estimate_find_contact_data_job` and `create_find_contact_data_job`. A separate tool, `enrich_ip`, sits alongside them. This set of five is part of the Leadfeeder connector listed in the Claude marketplace.